A hash and a parameter object can describe the same Claude API message in Ruby, and both work in a request. They differ in type safety: the hash has none. The Anthropic Ruby SDK includes comprehensive RBI definitions for the Sorbet type checker, with no sorbet-runtime dependency, and the typesafe form of a message is an instance of `Anthropic::MessageParam`.

```ruby
# Works, but not typesafe
untyped = {role: "user", content: "Summarize this paragraph."}

# Typesafe
typed = Anthropic::MessageParam.new(role: "user", content: "Summarize this paragraph.")

anthropic = Anthropic::Client.new
anthropic.messages.create(
  max_tokens: 1024,
  messages: [typed],
  model: Anthropic::Model::CLAUDE_OPUS_5_6
)
```